A reply to a subagent in a Claude Managed Agents (beta) multiagent session reaches the right thread without the client naming that thread. Although the request arrives on the primary thread marked with `session_thread_id`, the server finds the destination from the ID of the tool call. To approve or deny a paused call, send `user.tool_confirmation` with `tool_use_id`. To return the output of a custom tool, send `user.custom_tool_result` with `custom_tool_use_id`.